Discovery, schema inspection, and safe operational workflows in TDengine IDMP are the three kinds of work that one Claude marketplace plugin says its packaged skills are for. Those skills range from reading attribute values to reviewing import/export records. A Claude user who wants that coverage can find it in the Claude plugin marketplace under the name IDMP Plugin.